A client-insights manager has one set of survey findings and six audiences who each want their own version. With everything done by hand, her team can realistically produce two.

Thomson Reuters CTO Joel Hron described this constraint in a Q&A with Anthropic about Cowork, the product that lets Claude complete file-based tasks autonomously. He said Cowork helps teams work at a scale that was hard to justify before. Teams producing survey-based insights can now tailor analyses and client-ready materials to different audiences far more efficiently, because Cowork helps parallelize effort that used to be manual and capped how many tailored outputs were possible. People still validate, refine and decide. Hron added that Thomson Reuters was starting to experience such shifts in its engineering processes with Claude Code, and that Cowork has the potential to drive similar change in other parts of the business.